**Keep the deliberately broken conversation away from production**

Confirming that the Claude API really reports a mismatched `thinking` block means sending a conversation broken on purpose: a block is created, replayed honestly, then replayed with the first user message edited. Production traffic is never the place for this, and a test key is the right credential. The run applies to models with preserved thinking, such as Claude Fable 5.2, and is the self-test that proves the preserved-thinking check's enforced path.